**Tool use request in an MCP flow**

A tool use request is the response Claude returns when it decides that it needs one of the Model Context Protocol (MCP) tools your server supplied. It goes to your server, which recognizes it and asks the MCP client to execute the tool with the arguments Claude specified. The MCP client then sends a `CallToolRequest`, the MCP message for running a specific tool, to the MCP server that provides it.